**Q: oc-status flags?**

The oc-status skill in the litigation-legal plugin of anthropics/claude-for-legal, which drafts status-request emails to outside counsel, accepts three flags. Its argument hint lists them like this:

```
[--all | --slug=foo | --no-gmail]
```

- `--all` drafts an email for every active matter, regardless of how recently it was updated.
- `--slug=[slug]` drafts for one matter only, as an ad-hoc request. The slug is the identifier used for the matter's folder.
- `--no-gmail` skips creating Gmail drafts even if the Gmail MCP is available.

As an example, `/litigation-legal:oc-status --slug=foo` produces a draft for the matter whose slug is `foo` and no others.